# How to prepare a Claude Enterprise spend-governance proposal for your budget owner

A spend-governance posture for Claude Enterprise answers three questions: where do the defaults sit, how often is spend reviewed, and what happens before a spend cap moves? Getting there takes two judgment calls, one on review frequency and one on whether any group's spend needs an additional review of its own. These steps turn that into a proposal.

1. **Write down the organization-wide default model.** Most members never touch the model picker, so most usage runs on this default.
2. **List the role exceptions.** Model access and effort caps (limits on the effort level a role can use) can be set per role in Claude Enterprise. For each custom role that needs something other than the organization-wide setting, record its default model and its effort cap.
3. **Pick a review cadence.** Monthly is the recommended starting point. Spend changes slowly after the defaults are set, and a monthly look at the analytics dashboard catches a trend early enough to act on it. Plan a tighter schedule if the spend picture is still forming.
4. **Name who runs the review,** and put the first one on the calendar.
5. **Note the first three checks** you will run when a cap-increase request comes in.
6. **Draft the guidance.** Write three lines to add to your organization instructions, which reach members inside the conversation as soft steering and are not a hard limit. Also write the note for members that you will send at rollout.

Bring the budget owner three things to agree on:

- the defaults you are proposing;
- the review cadence and the person who runs it;
- the rule you will apply before approving any cap increase.